`reg-gap-analysis` and `policy-monitor` are two tools in the `ai-governance-legal` plugin from Anthropic's claude-for-legal repository, and each covers a different direction of change. `reg-gap-analysis`, also called the gap check, handles incoming regulations. `policy-monitor` handles internal practice drift, meaning drift between a team's AI governance policy and what the team does in practice. The plugin's README sums up the split as "Different tools for different directions of change."